**If the maintenance export is out of date, how can I get recent work in front of the breakdown-diagnosis skill?**

Claude for Manufacturing's breakdown-diagnosis skill has three mitigations built in for running without a live CMMS (maintenance management system) connector, and it says any one of them recovers most of the value. First, the technician can trigger an on-demand export before the run. Second, you can paste or upload work orders for the affected asset. Third, you can simply describe recent work in the conversation. The skill treats that spoken account as real evidence, giving the example "We were in there last Tuesday for the same thing."